Ending the flow of raw screen-share frames takes three steps in the Zoom plugin's Zoom Video SDK example. First the delegate, the object receiving frames, is detached from the pipe returned by `pShareAction->getSharePipe()`, provided the pipe is non-null. Next the delegate is freed with `delete`. Last, its entry is removed from `shareDataDelegates_`, the map that tracks subscriptions. These steps make up the function `UnsubscribeFromShareRawData`, and the SDK call for the first of them is `unSubscribe`, given the stored delegate:

```cpp
sharePipe->unSubscribe(it->second);
```